The jurisdiction footprint is one of the topics in Part 1 of `cold-start-interview`, the setup skill of Anthropic's product-legal plugin (anthropics/claude-for-legal), and the skill notes that "even rough is fine." Claude asks where users are (US-only, US + EU, global) and where employees and data centers are. It also asks which markets drive a disproportionate amount of risk calibration, for example heavy EU exposure, a specific state regime the user watches, or a country whose local regulator the company is in dialogue with.